`response.content` holds the blocks that make up Claude's answer to a Messages API request about a Files API document. TypeScript code iterates over it, tests each block with `block.type === "text"`, and prints `block.text` for those that pass. `client` is an `Anthropic` instance and `uploaded` is the result of `client.files.upload`.

```typescript
const response = await client.messages.create({
  model: "claude-opus-5-6",
  max_tokens: 16000,
  messages: [{
    role: "user",
    content: [
      { type: "text", text: "Summarize the key findings in this report." },
      { type: "document", source: { type: "file", file_id: uploaded.id } },
    ],
  }],
});

for (const block of response.content) {
  if (block.type === "text") console.log(block.text);
}
```